# Timeline of a portfolio question to the head of research

Anthropic's research-desk workshop (cwc-workshops repository) runs a head-of-research agent on Claude Managed Agents. The head hands work to filing analysts through `dispatch_analysts`, a custom tool, meaning a tool whose work is done by the app's own server.

**Before the question.** In Act 2, TODO(workshop-4) in `src/lib/provision.ts` declared the tool as a name, a description of when the head should use it, and a JSON schema of `tickers` and an optional `focus`, with no implementation. Act 5 supplies that implementation through TODO(workshop-7) in `src/lib/orchestrator.ts`.

**The question.** The workshop's example is:

> Look at NVDA, AMD and MU — rank them by margin durability and tell me where inventory is building.

**Step 1.** The head reads the desk memory.

**Step 2.** It calls the tool. The head's stream delivers an `agent.custom_tool_use` event, and the session goes idle at `requires_action`, where it stays until the server answers.

**Step 3.** The server fans out one analyst session per ticker using `analyzeMany` in `src/lib/analysis.ts`. This function ships already implemented, and the Scorecards tab uses it too. It is a small worker pool over `analyzeTicker`, with a concurrency ceiling that the developer sets.

**Step 4.** The validated scorecards are compiled and returned as a `user.custom_tool_result`, matched to the call by the tool-use event's id.

**Step 5.** The head writes the ranked report in the same conversation.

**Afterwards.** A follow-up that needs only memory causes no dispatch. Closing the browser tab and reopening it leaves the conversation intact, since it never lived in the browser.